**Q: I ran the PIA skill in privacy-legal and it asked "Which matter is this for?" My in-house colleague never sees that. Why the difference?**

It depends on the `## Matter workspaces` setting in the practice-level CLAUDE.md, which the `pia-generation` skill of the privacy-legal plugin (anthropics/claude-for-legal) checks before it writes a Privacy Impact Assessment (PIA). If `Enabled` is `✗`, the default for in-house users, the skill uses practice-level context and the matter machinery stays invisible. That would explain your colleague's experience. If the setting is enabled and no matter is active, the skill asks which matter the work is for. You can answer by running the switch command or by saying `practice-level`:

```
/privacy-legal:matter-workspace switch <slug>
```